**Is deduplication optional if my SIEM loader is otherwise reliable? And when is it safe to forget an ID?**

For Security posture activities from the Compliance API Activity Feed, deduplication on `id` is required. Each scheduled run re-reads a look-back window (4 hours for frequent runs, 15 days for the daily re-read), so consecutive runs return many of the same activities however reliable the loader is.

Forgetting an `id` depends on the daily re-read. Record the start time of each one that completes, and delete an `id` only if you stored it more than 16 days before the latest recorded start. If that start is November 20, 2026 at 02:00 UTC, only IDs stored before November 4 at 02:00 UTC can go. The cutoff is measured from that recorded start and compared with the time you stored the `id`.